Sofia maintains a remote MCP (Model Context Protocol) server for her company's design system, and users sign in through a separate OAuth service. She needs Claude Code to work out which service handles that sign-in, and she wondered what her server must publish to make this possible.

The answer is a standard discovery mechanism. Claude Code 2.1.85 (March 26, 2026) changed MCP OAuth to follow RFC 9728, Protected Resource Metadata discovery, to find the authorization server. In Sofia's setup the MCP server is the protected resource, and the OAuth service is the authorization server. She publishes Protected Resource Metadata for her MCP server as RFC 9728 describes, identifying that authorization server, and Claude Code 2.1.85 or later follows the metadata to find it. Testers can run `claude --version` to confirm that their build includes this change.